Searching the agent definition turns up nothing for the engineer at a bike-share operator, who was asked to switch a station-rebalancing planner's tools to asynchronous mode. He is looking at the wrong call.

In Claude Managed Agents (`client.Beta` in the Go SDK), async tools are turned on when the session is created, through the `AsyncTools` field of `anthropic.BetaSessionNewParams`. The field is a union, and the `OfEnabled` variant selects the enabled setting:

```go
session, err := client.Beta.Sessions.New(ctx, anthropic.BetaSessionNewParams{
    Agent:         anthropic.BetaSessionNewParamsAgentUnion{OfString: anthropic.String(agent.ID)},
    EnvironmentID: environment.ID,
    AsyncTools: anthropic.BetaManagedAgentsSessionAsyncToolsParamsUnion{
        OfEnabled: &anthropic.BetaManagedAgentsSessionAsyncToolsEnabledParams{},
    },
})
if err != nil {
    panic(err)
}
```

`OfEnabled` takes a pointer, and the `anthropic.BetaManagedAgentsSessionAsyncToolsEnabledParams` struct can be left empty. The `agent` and `environment` values already exist, so the engineer edits only the `client.Beta.Sessions.New` call.